The `thread` field being present in code does not prove that the Claude API accepted it. A message thread lets calls after a conversation's first send only their new messages, so acceptance shows up in the size of the second request. Check that request's byte count before running any timing; this confirmation is the first step of measuring a thread.